**I'm on call and writing a triage note for 400 errors from Claude Sonnet 5.6. How would you split the likely causes?**

The Claude Sonnet 5.6 (`claude-sonnet-5-6`) reference points to two kinds of cause.

1. **Request settings.** Forced tool use, prefill and sampling parameters are examples of settings that can return a 400. They are covered under "Request requirements" at https://platform.claude.com/docs/en/models/sonnet-5-6/migration-guide#request-requirements.
2. **Edited conversation history.** Changing earlier turns can return a 400 when the application sends thinking blocks (the model's thinking from previous responses) back to the model. The explanation is at https://platform.claude.com/docs/en/build-with-claude/preserved-thinking.

Your note can therefore ask two questions. Which settings did the failing request carry? Did the application alter any earlier turn while passing thinking blocks back?